**Feature flags for "show sources" and "search the web": are they independent?**

*Our chat product has two toggles. One sets `citations.enabled` on the `search_result` blocks we send to the Claude API, and the other adds the web search tool. QA wants all four combinations supported.*

One of the four isn't allowed. When the web search tool is enabled in a Messages API request, citations must be enabled on all `search_result` blocks in that same request. So "web search on, citations off" is out whenever the request contains your own search results. Citations are disabled by default, which means leaving the field out doesn't meet the requirement either. Have the web toggle force `"citations": {"enabled": true}` onto every block. If a user turned sources off, hide the references in your interface instead.